**I thought Claude Code could only edit files and run shell commands. A coworker says it opened an app on her Mac. How?**

She was probably using computer use, a Claude Code feature that lets Claude open apps and control your screen on macOS. It extends Claude's reach beyond files and commands to the applications on your display. Access depends on your plan: computer use is available in the command-line interface on macOS with a supported plan, and Claude Code Desktop offers it with a supported plan as well. If the task lives entirely in a browser, the separate Chrome integration automates browser work with your logged-in sessions.